Claude Code became the daily driver for CircleCI's engineering team, beyond the company's work on its agent Chunk. According to the CircleCI case study, 90% of the engineering team used Claude Code, and daily usage jumped 9x since structured adoption of the tool began at the company.